Oskar writes a command-line tool for a consulting firm whose clients reach Claude in different ways: some directly, some through AWS and some through Google Cloud. The tool prints each client's agent runs. He has sketched three separate tables of version and beta values, assuming every cloud needs its own.

One table is enough for this call. The examples for List Sessions, the beta Claude API endpoint (`GET /v1/sessions`) that lists Managed Agents sessions, send the same two headers on `api.anthropic.com`, on Claude Platform on AWS and on Google Cloud (Anthropic managed):

```bash
-H 'anthropic-version: 2026-10-21' \
-H 'anthropic-beta: managed-agents-2026-04-01'
```

The URL and the authentication are what change. `api.anthropic.com` takes an API key as a bearer token, Claude Platform on AWS uses SigV4 signing, and Google Cloud takes a Google Cloud access token. Oskar defines the two headers once and shares them across all three requests.